**The entry's `uri` already points at `SKILL.md`. Can my MCP server list just the extra files in `resources`?**

No, `SKILL.md` has to appear there too. Under the Model Context Protocol (MCP) Skills Extension proposal (SEP-2640, Final status, created 2026-04-23), a `resources` array MUST be complete: it lists every file of the Agent Skill exactly once, including an item that matches the top-level `uri` and carries the digest and size of `SKILL.md` itself.

```json
"resources": [
  {
    "uri": "skill://acme/billing/refunds/SKILL.md",
    "digest": "sha256:b2c3d4e5...",
    "size": 3871
  },
  {
    "uri": "skill://acme/billing/refunds/examples/email.md",
    "digest": "sha256:c3d4e5f6...",
    "size": 962
  }
]
```

The digests here are abbreviated. Every listed `uri` MUST be either the skill's `SKILL.md` or a file within the skill's directory, so files from outside that directory cannot be included.